**Q: I'm new to sales and have a renewal meeting coming up. A teammate told me the Endgame plugin for Claude can help me get ready, even with working out who'll attend. Was she right?**

She was. The Endgame plugin for Claude includes a skill named `meeting-prep`, and its listing says it prepares a GTM (go-to-market) user for a customer, prospect, partner, renewal, implementation or internal account meeting. Renewal meetings like yours are named in that list. The skill is meant to be used when someone asks to prep for a meeting, to get a pre-read (material to read beforehand) or to identify attendees. That last request is the one your teammate described.